A Dream is an asynchronous memory-consolidation job. The Claude Compliance API tracks Dreams in its activity feed, `GET /v1/compliance/activities`, through three activity types. `platform_dream_created` records that a Dream was created. `platform_dream_cancelled` records that a Dream was cancelled before it completed. `platform_dream_archived` records that a Dream was archived. Each of the three identifies the job with a `dream_id`.